When no connectors are available, the business-pulse skill in Anthropic's small-business plugin normally has Claude ask the owner for a few key numbers. If the owner would rather not type them, the skill directs Claude to two sibling skills that run off a file export: `cash-flow-snapshot` and `report-builder`, both of which take a CSV. Claude is also told to say plainly that this route gives a partial picture, not the full one.